`permission_policy` appears at two different depths in the `tools` list of a Claude Managed Agents agent. On the `agent_toolset_20260401` entry it is nested under `default_config`, and on a custom tool it is a top-level key. Under the `auto` policy shown in these Python fragments, a call can pause for your approval.

```python
# inside the agent_toolset_20260401 entry
"default_config": {"permission_policy": {"type": "auto"}},

# directly on a "type": "custom" entry
"permission_policy": {"type": "auto"},
```